Each action in the Claude API's `ant` CLI has flags of its own: creating a session uses `--agent` and `--environment-id`, while creating a message uses `--model` and `--max-tokens`. To see which flags and parameters belong to one specific command, write out its resource and action, then finish the line with the help flag.

```bash
ant beta:sessions create --help
```

Sessions are a beta resource, which explains the `beta:` prefix. Appending `--help` is the method for every subcommand of `ant`.